**The list response for organization webhook endpoints**

`GET /v1/organizations/webhooks`, or `client.beta.organization.webhooks.list()` in the Python SDK, returns an organization's webhook endpoints (Claude API, beta). A page holds up to 20 by default, and `limit` raises that to as many as 100. If `has_more` is `true`, pass the response's `last_id` as `after_id` for the following page. With no endpoints registered, the API answers:

```json
{
  "data": [],
  "has_more": false
}
```